**Q: My assistant on Claude Opus 5 has three tools. For one screen it must act with some tool; for another it must use `send_email` specifically. Which setting goes where?**

Both cases use `tool_choice`, and the difference is who selects the tool. For the first screen, Claude has to call at least one tool and picks which:

```json
{"type": "any"}
```

For the second, you make the pick and Claude has to use that tool:

```json
{"type": "tool", "name": "send_email"}
```

These two forcing values work only on models that support forced tool use, such as Claude Opus 5 and Claude Fable 5. Claude Opus 5.5 and 5.6, Sonnet 5.5 and 5.6, Fable 5.1 and 5.2, and Mythos 5.1 and 5.2 return a 400 for either one, which matters if you upgrade later.